Screen space is tight on a technical writer's laptop, and he has kept an extra window open ever since he paired a desk gadget with the Claude app, afraid that closing it would cut the link. He can close it. Once a device is paired, the Hardware Buddy BLE bridge in Claude for macOS and Windows, which connects the app to Bluetooth LE devices, reconnects automatically in the background. The Hardware Buddy window needs to be open for only three purposes: the initial pairing, the stats panel that shows the device's status, and the drop target used to send a folder to the device. When he wants one of those, **Developer → Open Hardware Buddy…** opens the window.